# Choosing a hook type in Claude Code

Hooks are handlers that Claude Code runs at set points in its lifecycle. The `type` field decides what kind of handler runs, and the right value depends on where the decision logic lives and what it has to look at.

**A fixed rule that a script can apply: `type: "command"`.** A command hook runs a shell command. Its only channels back to Claude Code are stdout, stderr and its exit code, and it can't trigger `/` commands or tool calls. Any text it returns through `additionalContext` arrives as a system reminder, which Claude reads as plain text.

**Logic that belongs on a server: `type: "http"`.** An HTTP hook POSTs the event data to an endpoint and runs no shell command. The request carries the same JSON that a command hook would read from stdin, and the endpoint answers in the response body, in the same JSON output format. This type fits a web server, a cloud function or an external service, for example an audit service that a whole team shares.

**Judgment, where the event data is enough: `type: "prompt"`.** A prompt hook makes one LLM call. Pick it when the hook's input data alone contains what the decision needs.

**Judgment, where the repository must be checked: `type: "agent"`.** An agent hook spawns a subagent that can read files, search code and use other tools before it returns a decision. Pick it when a condition has to be verified against the actual state of the codebase, by inspecting files or running commands.

Agent hooks carry a warning that the choice should account for: they are experimental, and their behavior and configuration may change in future releases. For production workflows, command hooks are the preferred option.